An engineer at an online bank upgrades the schema validator in the event pipeline and wonders whether the converter for Anthropic events still puts values in the right attributes. The converter turns Security posture activities from the Compliance API into Open Cybersecurity Schema Framework (OCSF) events.

Anthropic's mapping targets OCSF 1.6.0. Anyone validating against a different version should check the mapped attributes against that version, because meanings and names shift between releases.

Two examples show the kind of change to look for. The 1.6.0 mapping copies the activity's `id` into `metadata.uid`. In OCSF 1.7.0, `metadata.uid` identifies the OCSF event itself, and the identifier from the originating system belongs in `metadata.original_event_uid`. The 1.6.0 mapping also sends a system actor's `actor.service` to `actor.app_name`, an attribute that OCSF 1.9.0 deprecates in favor of `actor.application`.